Waiting until a prompt cache miss appears and only then opting in leaves you one step behind on the Claude API. The comparison you want needs a stored fingerprint of the previous request, and the API keeps nothing for a request that did not opt in. A developer who enables cache diagnostics on turn 5 alone has no record of turn 4 to check against. The remedy is to opt in from the very first turn and on each turn afterwards, which is done by always including the `diagnostics` object.